**`advisor_tool_result` content block**

`advisor_tool_result` is the content block that reports the advisor tool's outcome in a beta Claude Messages API response (`POST /v1/messages`). It has a `tool_use_id` and a `content` field, and `content` has three possible shapes:

- `advisor_result`, with `text` and `stop_reason`
- `advisor_redacted_result`, with `encrypted_content` and `stop_reason`
- `advisor_tool_result_error`, with `error_code`

```json
{
  "type": "advisor_tool_result",
  "tool_use_id": "...",
  "content": {"type": "advisor_result", "text": "...", "stop_reason": null}
}
```